Which data a condition can inspect in Anthropic's hookify plugin follows from the event that the rule listens to. A file rule may look at `file_path`, `new_text`, `old_text` or `content`. A bash rule looks at `command`, and a prompt rule can look at `user_prompt`. Whichever is selected becomes the value of the `field` key in an entry of the hookify rule's `conditions` list.

```yaml
event: file
conditions:
  - field: file_path
    operator: regex_match
    pattern: \.env$
```